**3P deployment with Claude Console sign-in: what users see in Claude Desktop**

A third-party (3P) deployment with Claude Console sign-in changes Claude Desktop from the app's next launch. People sign in with Claude Console and can't switch the app to a claude.ai account. The Code tab no longer lists sessions that they started with a claude.ai account. Any Console organization remains selectable, a personal one included, even when Claude Code's `forceLoginOrgUUID` is set. Administrators limit that choice by keeping the device on its managed profile.